A developer marks `query_database` as callable only from Claude's code, then tries to require that tool on a Claude API request. The request fails with HTTP 400 and an `invalid_request_error`, because the tool's `allowed_callers` list has no `"direct"` entry. Including `"direct"` in the list resolves the error, and so does dropping the requirement so that Claude invokes the tool from its script. The underlying limit belongs to programmatic tool calling (code execution version `code_execution_20260120` or newer): a call from code to a particular tool cannot be forced with `tool_choice`.